**Q: Where in the connector list do I see which tools our owner has restricted? Is it a map from tool name to on/off?**

It is an array called `tool_policies`. In a List Connectors response (`GET /v1/organizations/connectors` on the Claude API), each entry holds a `tool_name` and a `max_permission`:

```json
"tool_policies": [
  {
    "max_permission": "allow",
    "tool_name": "tool_name"
  }
]
```

`max_permission` is the most a member may choose for that tool: `allow` (Claude calls it without asking), `ask` (the member approves each call) or `blocked` (the tool cannot be used). A `tool_name` of `*` is the connector-wide default and comes first. A tool without an entry is unrestricted. The Connectors API is in beta and is available only to Claude Enterprise organizations without HIPAA readiness enabled.